**When I create or update a Claude API telemetry destination, is the workspace coverage set with a separate "Params" type that mirrors the all, include and exclude choices?**

Yes. In the beta Telemetry Destinations endpoints, a create or update request sets the workspaces that a destination covers with `BetaTelemetryDestinationWorkspacesParams`. Its value is one of three types: `BetaTelemetryDestinationWorkspacesAllParams`, `BetaTelemetryDestinationWorkspacesIncludeParams` or `BetaTelemetryDestinationWorkspacesExcludeParams`. These parallel the three variants of `BetaTelemetryDestinationWorkspaces`, the type without the suffix, which are `BetaTelemetryDestinationWorkspacesAll`, `BetaTelemetryDestinationWorkspacesInclude` and `BetaTelemetryDestinationWorkspacesExclude`. The `Params` form is the one that describes coverage as a request sets it, whether the request registers a new OpenTelemetry destination or changes an existing one.